At noon, Rafael changed his preferences so that the agent on his GitHub pull requests would leave reviewer comments to him. At two o'clock, it answered a reviewer on a pull request that it had been watching since Monday.

The agent is PR Steward, part of Claude Code, and the timing explains what Rafael saw. PR Steward reads your personal settings, kept under **PR Steward** in **Settings > Code** on claude.ai, at the moment it starts on a pull request. A change to those settings applies to later starts. It had started on Monday's pull request before Rafael edited anything.

For that one pull request, which he opened, Rafael can give an instruction in a comment that begins with `@claude`. He can also stop PR Steward there by commenting `@claude stop` or removing the `claude-pr-steward-watching` label.